Mei's research assistant splits work across several threads. Her interface checks for pending questions only when the whole session goes quiet, so a sign-in request from one thread sat unseen for twenty minutes while the others kept working.

Claude Managed Agents on Amazon Bedrock (beta API) sends `session.status_idle` only when every thread is idle, which makes it the wrong trigger. Mei should act on `agent.mcp_elicitation` as soon as it arrives. That event means an MCP server needs the person who created the session to do something, such as sign in, before a tool call can finish.

The waiting thread also signals its state separately. Its `session.thread_status_idle` event has `stop_reason.type` set to `requires_action`, and `stop_reason.event_ids` holds the elicitation event's id. Her interface can use that id to match the paused thread with the request it is waiting on.